Carmen, a marketing coordinator, runs her Claude Desktop tasks with approvals skipped. Lately Claude moves through websites almost without stopping to ask her, and she mentions this to her administrator.

The mode she uses is Bypass permissions, which tasks call Skip all approvals. For third-party (3P) deployments, Claude Desktop v20.24353.0 (2027-01-05) changed it so that Claude's steps in the built-in browser and in Chrome run without Auto mode's check and mostly without asking. Deny rules and ask rules still apply in this mode, so whatever those rules cover is still blocked or still prompts her.

An administrator who would rather not offer the mode can turn it off by setting `disableBypassPermissionsMode` to `true`.